**Why MCP extension package names survive the lifecycle change**

Code that depends on a Model Context Protocol (MCP) extension by package name or module path keeps working after the introduction of Experimental, Beta and Stable stages, and repository URLs stay valid too. Each repository retains its name, because the stage is recorded in a specification directory instead. Repositories that were already Experimental, the ones named with the `experimental-ext-` prefix, are not touched at all. This no-rename guarantee is part of SEP-3392, Extension Lifecycle, created on 2026-09-25.